`"drop_block"` is a value of `prefix_mismatch_behavior` (under `thinking.block_binding`, beta header `thinking-binding-controls-2026-08-01`) that can be used in production on the Claude API. It lets a request succeed when a condition for keeping thinking valid after compaction doesn't hold, on models with preserved thinking such as Claude Fable 5.1. Each dropped block appears in the response's `input_transformations` with `reason: "prefix_binding_mismatch"`. If an entry's `path` falls in a kept turn, one that follows the compaction block, a condition failed for that turn's thinking.